Because absolute size depends on a company's scale, Revenue, EBITDA and Net Income columns need no maximum, quartile, median or minimum in a peer comparison. Market Cap and Enterprise Value are left out too, since they cannot be compared across companies of different sizes. The statistics belong under nine comparable metrics instead: Revenue Growth %, Gross Margin %, EBITDA Margin %, EPS, EV/Revenue, EV/EBITDA, P/E, Dividend Yield % and Beta. This split between size metrics and comparable metrics is the guidance of the comps-analysis skill in anthropics/financial-services.